An on-call engineer, Tomasz, is looking at logs from a failed job that tried to register the company's token provider with Anthropic. The job recorded only the HTTP status, so he cannot tell which specific error came back, and he has been guessing from the number alone.

The job uses Create Federation Issuer (`POST /v1/organizations/federation_issuers`), the beta Claude API endpoint for adding a trusted OIDC issuer for workload identity federation. Its endpoint-specific error code sits in the response body, at `error.details.error_code`. The code this endpoint can return there is `sandbox_egress_restricted`, paired with HTTP status 403. General HTTP errors remain possible too, as with any method.

If the job saves the body to `response.json`, Tomasz can extract and log the code with `jq`:

```bash
jq -r '.error.details.error_code' response.json
```